Messages and outcome definitions are the only things a developer can hand to a Claude Managed Agents (beta) session as it is being created. A tool result cannot be supplied that early because the agent has not taken a turn, which rules out `user.tool_result`, `user.custom_tool_result` and `user.tool_confirmation`. With no turn to halt, `user.interrupt` is out too, and `system.message` is likewise refused. That leaves `user.message` and `user.define_outcome` as the valid contents of `initial_events`.